The `clear_at` field accepts exactly two values on a Claude Messages API `role: "system"` message, under the `mid-conversation-system-clear-at-2026-08-21` beta header. With `"never"`, which is the default, the message renders at its position each time a request includes it; rendering means the model receives the text. With `"next_user_message"`, the message becomes turn-scoped and reaches the model for one turn.

```json
{
  "role": "system",
  "clear_at": "next_user_message",
  "content": "Request independent reads in one turn."
}
```